# Escalation guide: who resolves a refused registration?

Registering a Google Cloud Storage bucket through the Admin API is an early step in customer-owned storage for Enterprise Frontier Safeguards (beta). The call creates an External Storage, which is Anthropic's record of the bucket you plan to use and which lets the Claude Console fill in your Terraform commands. The Claude Console shows it as a storage destination. Registration builds nothing in Google Cloud, because the Terraform file creates the bucket afterward.

When the request fails, `error.details.error_code` names the cause. Its value tells an on-call engineer whether to fix the problem directly or hand it on.

## The engineer can resolve these

- **`unsupported_region`**: resend with `us-east5`, or choose another region listed under **Connect storage** in the Claude Console.
- **`storage_already_registered`**: the organization registered this bucket earlier. Look up the existing record with `GET /v1/organizations/external_storage` and continue with that record's `id`.

## These concern the organization's access

- **`provider_not_allowed`**: customer-owned storage on Google Cloud Storage specifically isn't available for the organization. Contact the Anthropic account team.
- **`grant_required`**: Anthropic hasn't approved the organization to use customer-owned storage.
- **`organization_not_eligible`**: Anthropic doesn't offer customer-owned storage to the organization. Read the `message`, which either states the reason or asks you to contact the Anthropic account team.

## Telling the last three apart

The scope differs in each case. With `provider_not_allowed`, the obstacle is the provider, Google Cloud Storage. With `grant_required`, it is a missing approval for customer-owned storage. With `organization_not_eligible`, the feature isn't offered to the organization, and the `message` carries the detail to include when you escalate.